Which header carries the value decides which Claude Code helper setting to use with an organization's LLM gateway proxy. A credential that belongs in `Authorization` or `x-api-key` comes from the command named in the `apiKeyHelper` key. A short-lived token that travels in some additional header needs a command that outputs that header in JSON form, and the settings key that points to such a command is `customHeadersHelper`.